# Design note: how the MCP release cycle shapes SEP review

Formal review of a Specification Enhancement Proposal (SEP), the design document behind a Model Context Protocol (MCP) change, is tied to the release calendar.

**The window.** Core Maintainers take up SEPs with the `in-review` status during the release cycle's review window. The window opens 6 months before release and runs until the soft freeze date.

**The queue.** Release managers sort the SEP review queue on two keys. Alignment with the roadmap comes first, and the date on which a proposal became ready for review comes second. They publish each meeting's agenda, with links to the proposals, 2 weeks ahead.

**The criteria.** Reviewers weigh four things:

- the working prototype
- the benefit to the MCP ecosystem
- community support and consensus
- the fit with the roadmap and the design principles

Roadmap fit therefore matters twice, once for queue position and once in the review itself.

**The vote.** Following the presentation, the sponsor, meaning the maintainer who acts for the sponsoring group, opens a recorded vote lasting seven calendar days and links the record from the SEP PR. All seven days must elapse, and the vote must be over before the soft freeze date. A presentation held too close to that date leaves no room for the full period, and a vote that cannot conclude before the window closes is deferred to the next one.

**Additional rules.** A proposal that amends governance faces a higher bar, since it must also satisfy the stricter requirements of the governance amendment procedure. Lead Maintainers retain their existing authority.